**The Synapse.org plugin for Claude**

Synapse.org is a listing in the Claude marketplace, found at claude.com/marketplace/plugins/synapse-org, and it can be added to Claude from that page. Its one-line description reads "Search and metadata tools for Synapse scientific data." The two halves of that description, search and metadata, correspond to the two kinds of work the plugin supports.

Search is the way in. The plugin lets a user discover and explore scientific datasets that come from collaborative research projects. A user can search Synapse for genomics, imaging and clinical data, and the subject areas named in the listing are cancer, neurodegenerative diseases and rare diseases, followed by "and more."

Metadata, meaning information that describes a dataset, is the second half. With the plugin, a user can navigate the hierarchies in which Synapse projects are arranged and retrieve detailed metadata and provenance, the record of where data came from. The stated purpose is to understand what a dataset contains before downloading it.

Five tools make up the plugin:

- `get_entity`
- `get_entity_annotations`
- `get_entity_provenance`
- `get_entity_children`
- `search_synapse`

Four of the five names begin with `get_entity`, and the remaining one, `search_synapse`, is the only tool with search in its name.